**License of the Anthropic SDK for C#**

The Anthropic SDK for C#, the library for reaching the Claude API from C# applications, is licensed under the Apache License, Version 2.0. The project was under the MIT License earlier, and two things stay under MIT: versions released before the license changed, and third-party contributions that were merged before the change.